**Q: I figured a subagent has to use the same model as its parent so that it can reuse the parent's cache. Right?**

Neither part holds on the Claude API. A subagent, meaning a nested messages loop with its own context, is an independent call, so you can give it a different model string from the parent's, often a cheaper one. The Claude Cookbook, for example, runs a precedents lookup on Haiku while Opus is the notebook's default model.

The subagent also starts from a fresh prefix and shares no cache with the parent. That is the trade-off to weigh. The pattern wins when the subtask's tool results are large relative to the parent's cached prompt. In the Cookbook case, the subagent peaked near 117K input tokens against a parent prefix of roughly 13K.